The `anthropics/claude-tag-wif-gateway-sample` gateway for Claude Tag runs locally from a Python virtual environment. The steps are to install `requirements-dev.txt`, copy the example config and edit it with real values, then start the app on port 8000:

```bash
python3 -m venv .venv && .venv/bin/pip install -r requirements-dev.txt
cp config.example.yaml config.yaml  # then edit with your real values
.venv/bin/python -m uvicorn gateway.main:create_app --factory --port 8000
```

Docker is the alternative, with `config.yaml` mounted read-only at `/app/config.yaml` and downstream credentials passed as environment variables using `-e`.